All outbound traffic at a port-logistics company passes through an intermediary server, and an engineer is unsure whether to deal with it before or after installing the link between claude.ai and a berth-schedule MCP server.

That intermediary is a forward proxy, and for a Claude Enterprise MCP tunnel it comes first. The engineer sets up the forward proxy and only then starts the install. Two cases skip the step. One is when the proxy setup was already done for this install. The other is when a host is being added, because that procedure copies the first host's files.

Release versions matter as well. Images built for a forward proxy on one release don't carry over to a different one. If the release being verified differs from the one that the images were built on, the engineer builds them again on the verified release.